A student filmmaker has never written a prompt for a video generator and wants a simple pattern to fill in for a short, wordless shot. For Kling 3 Pro, the QuickDesign skill (part of the @quickdesign/cli tooling) offers a compact prompt skeleton:

```
<scene description>. <action / motion verbs OK here, unlike Seedance>.
<aspect ratio> format.
```

It has three parts in order. First she describes the scene, for example a foggy pier at dawn with one rowing boat. Next she writes the action; the skeleton notes that action and motion verbs are acceptable for Kling 3 Pro, unlike Seedance, so she can say the boat drifts away from the pier. Last comes the aspect ratio she wants, followed by the word "format." on its own line of the prompt.